Diego contributes to an open-source agent framework. A Model Context Protocol (MCP) feature that his users rely on has been approved for retirement, and they need more time than the schedule allows. He wonders whether a comment to the maintainers is enough.

It takes a new SEP, a proposal reviewed through the MCP SEP process. SEP-2596, the feature lifecycle policy created 2026-04-17, says that once a deprecation is Final, a further SEP is reserved for changes to the committed outcome:

- extending the deprecation window
- restoring the feature to Active
- shortening the twelve-month floor because of a security risk

Ordinary removal on schedule needs no SEP. Any contributor may propose an extension, so Diego can write one. A Maintainer or Core Maintainer sponsors it, Core Maintainers approve it, and Lead Maintainers retain a veto.